**A teammate mentioned "Resumable Messages" for Claude. Does that change how we handle broken streams?**

It does in two situations. Resumable Messages is a beta feature that a Messages API request can enable. When a request enables it, these cases have their own steps:

- The stream reaches `max_tokens` or the server timeout. It ends with a stop reason, and you can resume the stream if the `message_delta` event has a resumption token.
- The stream fails on a request that sent a resumption token. Send that request again with the same token.

Both sets of steps depend on the request having enabled the beta, so check that first when deciding how to recover.